Even an Access Transparency log with no new entries gets its latest checkpoint reissued when Anthropic replaces the ECDSA signing key, because the reissue under the new key covers all organizations. On the same day, signing moves to the replacement key and an `axt-verify` release containing it is published. For this beta log, the single day on which all three events happen is called the switch date.